**Parents of the `anthropic.messages.create` span**

`anthropic.messages.create` gets its parent differently depending on its source. From the Anthropic SDK, the parent is the OpenTelemetry span that's current in the application when it calls the method, and there's no parent if none is current. The SDK span's child is the API span for that request. From the Claude API, the parent is the span in the request's `traceparent` header, which is the SDK span when the SDK sent the request. A request without the header yields an API span with no parent.